**`cat -et /etc/synthetic.conf` before adding the `mnt` line**

`cat -et /etc/synthetic.conf` displays tabs as `^I` and line ends as `$`. Run it before defining `/mnt` on macOS for a self-hosted Claude Managed Agents worker that mounts memory stores (beta, Claude API).

- If `mnt^ISystem/Volumes/Data/mnt$` appears, the step is done.
- If another line starts with `mnt`, stop, because something else already defines `/mnt`.
- If the last line lacks `$`, first run `echo | sudo tee -a /etc/synthetic.conf`.

Then add the tab-separated line, once only, since each run appends another:

```bash
printf 'mnt\tSystem/Volumes/Data/mnt\n' | sudo tee -a /etc/synthetic.conf
```